`webhook-timestamp` and `webhook-id` are Standard Webhooks headers that SEP-3415, the Model Context Protocol (MCP) Events extension created 2026-10-05, uses against replay of captured webhook deliveries. `webhook-timestamp` supports a freshness window: a delivery is rejected after 5 minutes. `webhook-id` supports deduplication of deliveries. A third defence belongs to endpoint verification, the check made before delivery is activated, whose challenge nonce is single-use and short-lived.